Two separate types are called `MessageCreateParams` in Anthropic's C# SDK for the Claude API. One is a non-beta request type in `Anthropic.Models.Messages`, meant for `client.Messages.*`. The other is the beta-endpoint equivalent in `Anthropic.Models.Beta.Messages`, meant for `client.Beta.Messages.*`. A file that needs both can give each a C# alias, so that every use of the type shows which client path will receive it.

```csharp
using NonBetaParams = Anthropic.Models.Messages.MessageCreateParams;    // client.Messages.*
using BetaParams = Anthropic.Models.Beta.Messages.MessageCreateParams;  // client.Beta.Messages.*
```